The Managed Agents skill in Claude Code is the starting point when Jess Yan, product manager for Claude Managed Agents, builds a bespoke agent. She loads the skill and outlines a quick sketch of what she is looking for. In "Product development in the agentic era," she says that Claude then builds the agent and explains its integration steps along the way, so she can easily shift direction as needed.